Every Friday a community radio station's Ruby scheduler pulls the week's playlist from its database, writes it to a temporary file, uploads that file for Claude, and removes the temporary copy. The detour through the disk exists only because the developer assumed that uploads had to start there.

The Files API in the Anthropic Ruby SDK accepts content that is already in memory. Build an `Anthropic::FilePart` from the content, give it a `filename` and a `content_type`, and pass it as the `file:` argument of `client.files.upload`. This works with no beta header on SDK 1.64.0 or later.

```ruby
content = "Monday 08:00 Morning jazz\nMonday 10:00 Local news"

file = client.files.upload(
  file: Anthropic::FilePart.new(content, filename: "notes.txt", content_type: "text/plain")
)
```

The temporary file and its cleanup step can both be removed from the scheduler.